To mark which edits came from automation, a solar installer's developer appends "[bot]" to the text of Claude's Slack instructions each time her script runs. The tag clutters the instructions and does nothing for other settings.

The Activity Feed already carries this information. Each Claude Tag event that came from the Claude Tag API (beta, Claude Enterprise organizations only) has an `api_actor` as its actor. That actor is identified by the `apikey_` ID of the Enterprise Admin API key.

She can remove the tag, query the feed, and pick out the events whose actor is an `api_actor` with her key's `apikey_` ID. This matters because a change made in claude.ai records the same events as one made with the API, apart from a few exceptions such as replacing a secret. Events exist only for periods when the Compliance API is on.